m3-customer-service-rep, part of the Infor Industry AI for Claude plugin, runs a customer service rep's rush or expedited orders in Infor M3. The component captures and creates the order, and it checks credit, stock and supply. On the requested date, it either meets that date or says honestly that the date cannot be met.